Confidentiality and privilege have to be preserved end to end in legal work, and Anthropic's legal industry guide gives this as the reason it matters how Claude reaches a firm's data. Instead of relying on an uploaded copy, Claude can send queries straight to the provider's own system using the Model Context Protocol (MCP), an open standard. The components that link Claude to a specific data source in this way are called MCP Connectors.